A game studio wants several independent reviews of each code change. The developer begins creating "Reviewer 1", "Reviewer 2" and "Reviewer 3" as identical agents and worries about running out of room for other specialists.

Duplicates are unnecessary in a Claude Managed Agents multiagent session (beta). The roster, the coordinator's list of agents in `subagents.predefined_agents`, holds up to 20 entries, and at most one can be `self`, the entry for the coordinator itself. Each rostered agent can be spawned many times, so one reviewer entry serves all three reviews. In Python, inside `client.beta.agents.create()`:

```python
multiagent={"type": "multiagent_20261001",
            "subagents": {"type": "enabled",
                          "predefined_agents": [reviewer.id, test_writer.id, {"type": "self"}]}},
```

This roster uses three of the 20 entries. The coordinator's `system` prompt then says to send each change to three reviewers in parallel.